Reusing an Instagram design on Facebook at 1200×630 costs no generation, because no new Canva design is made for that row. Claude points this out when it summarizes a content calendar for the owner, counting the rows that go through Canva, the repurposes and the text-only email, and asking for approval to lock the plan before the next step. The July run for the sample HVAC company Okonkwo Mechanical shows this check in the worked example of the social-content-engine skill, part of Anthropic's small-business plugin.